For an AKS pod to obtain a Microsoft Entra token for the Claude API, the managed identity has to trust tokens from the cluster's OIDC issuer. With Entra Workload Identity that trust is narrow: it names the issuer URL in `--issuer` and a single Kubernetes service account, by namespace and name, in `--subject`. The Azure object that records it is a federated credential on the managed identity, created as follows with the issuer URL in `AKS_OIDC_ISSUER`:

```bash
az identity federated-credential create \
  --resource-group <RESOURCE_GROUP> \
  --identity-name <identity> \
  --name <name> \
  --issuer "$AKS_OIDC_ISSUER" \
  --subject system:serviceaccount:<namespace>:<service-account> \
  --audience api://AzureADTokenExchange
```